# Reference sheet: which telemetry destination field names does your client get?

The Claude API's telemetry destinations API manages where OpenTelemetry spans are sent. It had a beta, and the field names in a response depend on whether the request sends the header `anthropic-beta: telemetry-destinations-2026-08-11`.

| Caller | Sends the beta header | Field names returned |
| --- | --- | --- |
| HTTP request that sets the header | Yes | Beta names |
| HTTP request with the header removed | No | New names |
| SDK or CLI version released during the beta, sending the header | Yes | Beta names |
| Upgraded SDK or CLI, methods outside `beta` | No | New names |
| Upgraded SDK or CLI, methods still under `beta` | No | New names only |

Requests that send the header keep working. The last row is the easy one to miss: after an upgrade, the methods under `beta` still exist, yet they send no header, so code that reads the old names must change at the same time.

Four names differ. Three delivery health fields gain a `traces` level:

- `delivery_health.last_error` is now `delivery_health.traces.last_error`.
- `delivery_health.last_success_at` is now `delivery_health.traces.last_success_at`.
- `delivery_health.last_error_at` is now `delivery_health.traces.last_error_at`.

The fourth is in the response to a delete request, where `id` is now `telemetry_destination_id`.

To migrate HTTP code, drop the header and adopt these names. To migrate SDK or CLI code, upgrade and move the calls out of `beta`.

One more change belongs in the observability platform instead of the client. A query that takes a compaction's model or token usage from `anthropic.compaction` spans should take them from the `anthropic.model_request` spans nested under those spans.